Kwame manages a language-learning app and studies how people move through its lessons. His company is deciding among Amplitude, Mixpanel and Heap, and he wants to know how each choice would fit with the data plugin his analysts use.

Their plugin is the Data Analyst plugin from Anthropic's knowledge-work-plugins repository. Tools of this kind fall under its product analytics category, and the plugin's files refer to whichever one is connected by the placeholder `~~product analytics`. Amplitude is the included server, meaning that it is among the MCP servers pre-configured in the plugin's `.mcp.json` file. Mixpanel and Heap are listed as other options. All three fit, since any MCP server in the category works, and the difference for Kwame is that only Amplitude comes included.